**Glossary of Claude Platform credential terms**

These terms apply to accounts and organizations in the Claude Console (`platform.claude.com`).

**API key.** A secret that you create and then send with every request. Claude Platform has two kinds, and each is named for its main job.

**Developer API key.** The kind of key that works with the APIs that call Claude, including Messages, Files, and Managed Agents. The Claude Console shortens the name: each entry on its **API keys** page is labeled simply "API key", and those entries are Developer API keys. Personal keys and service account keys are two of the types.

**Admin API key.** The kind of key that works with the APIs that manage an organization and report on it.

**Service account.** A named identity in your organization that isn't a person.

**Workload Identity Federation (WIF).** A way for a workload to call the Claude API with short-lived tokens. An organization admin sets it up in the Claude Console, and it depends on an identity provider.

**Identity provider.** A service that hands your workload a signed token saying what that workload is. GitHub Actions, AWS, Google Cloud, and Kubernetes each issue tokens of this kind.

**OIDC token.** The name that many platforms use for the signed token that an identity provider issues to a workload.

**App Attest.** The method that lets an iOS or macOS app call Claude straight from the device. Using it involves registering the app. Like WIF, it gives the code a short-lived access token for one workspace, so there is no key to create, copy, or rotate.